**Drift between prompt and grader**

Drift between prompt and grader is a mismatch in an eval of a Claude application: the grader, the function that scores outputs, rewards something other than what the prompt requested. Two forms are common. The prompt says "at least X" while the grader passes only values strictly greater than X. Or the prompt asks for an explanation while the grader looks only at the number. Either form penalises models that follow instructions, so the grader has to be brought in line with the prompt.